# Timeline of a Research Only Run

This timeline follows the Research Only workflow of the clinical-trial-protocol-skill in Anthropic's anthropics/life-sciences repository. The workflow executes just two steps, each defined in a subskill file, which is a markdown file of instructions kept in `references/`. Results are stored as waypoints, files in the `waypoints/` directory.

**Before each step.** The skill has Claude check the metadata and skip any step that is already marked complete. A subskill file is to be read only when its step is ready to execute, never earlier.

**Step 0.** Claude is directed to read `references/00-initialize-intervention.md` and collect information on the device or drug.

**Step 1.** The instructions come from `references/01-research-protocols.md` and cover clinical research and FDA guidance. This is where the skill's built-in FDA database access supports regulatory pathway research. Six databases are used: 510(k), PMA, De Novo, Drugs@FDA, Orange Book and Purple Book. The skill goes to them by direct FDA database URL instead of running generic web searches.

**If either step fails.** The skill tells Claude to ask whether the user wants to retry or exit, and to save the current state so that the run can be resumed.

**After Step 1 succeeds.** Two waypoint files are read: `waypoints/intervention_metadata.json`, which holds the intervention details, and `waypoints/01_clinical_research_summary.json`, which holds the research findings. Claude is then told to turn them into a formatted markdown summary and write it to `waypoints/research_summary.md`.